**Q: I guess step one is installing Node, since the Claude API skill's eval runner is an `.mjs` file? Everything we have is Python.**

Skip the install. When neither `node` nor `bun` is present, which is common in Python-only projects, the runner can be written in the project's language. What matters is that it follows the same output contract:

- `results.jsonl` rows, holding per-case scores
- `traces/<id>_rep<k>.json` files, holding per-case transcripts
- `errors.jsonl`
- variant directories named `baseline` or `v<N>`

Field names and shapes come from the skill's field reference, `shared/evals/report/SCHEMA.md`. The Python runner also has to keep the scaffold's properties, including resume, backoff, a per-case wall-clock ceiling and the harness-integrity gate that only the user can approve.